**Invalid YAML in Claude Code skill frontmatter**

Invalid YAML between the `---` markers of a Claude Code skill's `SKILL.md` doesn't necessarily stop the skill from loading. The skill can still load, but without limits that the frontmatter was meant to set. One such limit is `disable-model-invocation`, the field that prevents Claude from triggering a skill automatically. A skill that loads is therefore no proof that its frontmatter is valid or that its limits are in force.